**After we switched `parentSettingsBehavior` to `"merge"`, the MCP servers our developers added themselves stopped showing up in Code sessions. Is that a bug?**

It is expected behavior in Claude Desktop on third-party (3P) under certain configurations. Setting `parentSettingsBehavior` to `"merge"` in Claude Code managed settings layers Claude Desktop's policy values under your Claude Code policy, and it has a side effect. When `managedMcpServers` lists a server, or when `allowedPluginMcpServers` is set, `"merge"` also prevents Code sessions from loading MCP servers that users add to Claude Code. Either condition is enough. Look for those two keys in your configuration, and before you roll `"merge"` out to more devices, check which MCP servers will load in Code sessions.